The secrets vault at a parking-payments company has a slow approval queue, so a developer files a ticket early for a new key to read the signed history behind Anthropic's access events. The ticket is unnecessary.

That signed history is the transparency log on Claude Platform, part of Access Transparency, which is available to eligible customers. It is read through the Compliance API with the same key and scope used for the Activity Feed: a Compliance Access Key with the `read:compliance_activities` scope. The company's existing feed job already holds that credential, and the log verifier can use it too.

One design point does deserve a ticket. The transparency log is in beta, and its endpoints and response shapes can change during the beta. The developer keeps the code that calls and parses those endpoints in one small module so that a change is easy to absorb.